A wedding-planning concierge needs a model to take over threads mid-way, and the choice is between Claude Opus 5.5 and Claude Sonnet 5.6. Existing threads come from a mix of Claude models, so the developer compares how much earlier reasoning each candidate could reuse.

Under preserved thinking, a model reads only some other models' thinking blocks. Claude Opus 5.5 reads blocks from itself, Opus 5, Sonnet 5.5, and Haiku 5.5. Claude Sonnet 5.6 reads those same four and its own as well. The pairing is therefore lopsided: Sonnet 5.6 reads Opus 5.5's blocks, but Opus 5.5 can't read Sonnet 5.6's.

Neither candidate reads blocks from Claude Opus 5.6 or from Claude Fable and Claude Mythos models. Unreadable blocks cause no error; the API drops them for that request, unbilled. If many threads began on Sonnet 5.6, Sonnet 5.6 is the one that retains their reasoning.